**Enterprise Frontier Safeguards on Google Cloud: scope and setup**

Enterprise Frontier Safeguards (EFS) is a beta offering that an organization using Claude Models on Google Cloud (Anthropic managed) turns on one workspace at a time. Once it is on, EFS covers every request to every model in that workspace. An organization that wants EFS on only part of its traffic therefore divides that traffic among separate workspaces. The Default Workspace cannot use EFS at all.

Setup proceeds in three parts. The organization first adds its cloud resources, meaning a storage bucket and an encryption key. It then turns on EFS for a workspace, and finally checks the setup. Planning comes ahead of all three, since several choices cannot be undone.

Three groups of people share the work. A cloud admin runs a setup file obtained from the Claude Console, which creates the Google Cloud Storage bucket and a key and grants Anthropic access. An Organization Admin, working in the Claude Console, connects the bucket, turns on EFS for each workspace and attaches any key. After setup, the organization's own reviewers review Safety Cases.

Anthropic charges nothing for EFS. The costs come from the cloud provider, which bills for storage, reads, writes and key operations, along with any network transfer that applies. Because Anthropic reads and writes the bucket from its own regions, network transfer costs can be affected, and the cloud account and region for the bucket should be chosen before setup starts.